**Q: What does the message content look like when I want to send a PNG and a question together to Claude on Vertex AI? I'm using Python.**

The user message holds a list of blocks: an image block for the picture and a text block for your question. The image block has the type `image` and a `source` object with the encoding type, the media type and the data. For a PNG:

```python
content = [
    {
        "type": "image",
        "source": {
            "type": "base64",
            "media_type": "image/png",
            "data": image_bytes,
        }
    },
    {
        "type": "text",
        "text": "What do you see in this image?"
    }
]
```

Here `image_bytes` is the base64-encoded string of the file. The Claude Academy course on Claude with Google Cloud's Vertex AI lists base64 as the only way to include an image.